**Telling the two kinds of MCP integration apart**

The host machine and the transport identify which kind of MCP integration for Claude is in use. A server that the developer hosts, that speaks HTTPS, and that is accessed through Anthropic's infrastructure is a remote connector. A server that executes on the user's own computer over stdio, where local and internal resources are within reach, and that is packaged as a `.mcpb` file for Claude Desktop, is an MCP Bundle (MCPB).